Verification of the Access Transparency transparency log, a beta feature read through the Claude Compliance API, happens on infrastructure that your organization runs. A verifier treats every API response as untrusted until it checks out against two anchors that you hold. One is the origin string, which you build from your organization UUID as `axt.anthropic.com/<your organization UUID>`. The other is the checkpoint, the signed statement committing to all log entries so far, that you stored at the end of your previous run.